Consider a Claude Managed Agents setup whose primary model is Claude Sonnet 5 and whose subagent runs Claude Opus 4.8. Appending system context with a `system.message` event fails here even though Claude Opus 4.8 supports the event, because it is delivered to the primary thread alone and subagent models play no part in the check. With the two models reversed, the check passes. The rejection in the first arrangement is the validation error `model_does_not_support_mid_conversation_system`.